**Q: Aren't cache diagnostics still pre-GA in the Anthropic Java SDK? I've been holding off on using them.**

A: There's no need to wait for that. Cache diagnostics became generally available (GA) in version 2.66.0 of the Anthropic Java SDK, released on 2026-09-28, as `diagnostics` on `Message` and on `MessageCreateParams`.

Upgrading to 2.66.0 brings other additions from the same release. It introduced the `between_tools` thinking type, added `include_inherited` and `source` to workspace rate limits, and gave the Claude Managed Agents events list filter typed event type values.